# Questions and answers on failures in an MCP TypeScript SDK v2 server

The answers below follow the mcp-builder skill's Node/TypeScript MCP Server Implementation Guide (SDK v2) in the anthropics/skills repository.

**Why did a successful tool call come back as an output validation error?**
A tool that declares an `outputSchema`, a schema for its structured output, must include matching `structuredContent` in every successful result. When it doesn't, the SDK replaces the result with that error. For this reason the guide reserves `outputSchema` for tools that always produce JSON.

**Can upstream data be passed straight into `structuredContent`?**
The guide advises building it from the schema instead, because the advertised `outputSchema` does not allow extra fields. Its example is `UserSchema.parse(raw)`, which validates the upstream data in the same step.

**Does the model see every error?**
No. The Model Context Protocol (MCP) has two error channels. Tool errors are tool results carrying `isError: true`, and the model reads those. Protocol errors are JSON-RPC error responses that go to the client application and never reach the model.

**Must a tool handler catch exceptions and build an error result itself?**
It may return `isError: true` directly, but throwing works as well. The `message` of the thrown error is used as the result text. In both cases the model is the reader, so the wording should say how to recover.

**Can a resource or prompt callback return `isError: true`?**
Those callbacks lack an `isError` channel. To report a failure, they throw `ProtocolError`.